A reviewer turned down Hana's garden-planning plugin entirely. She disagrees with the reasoning, but she'd also like to tidy a few things and send it back in, thinking she can argue the point afterward if the second try fails too.

The order matters in Anthropic's directory. Her submission was rejected, meaning it is stopped until she resubmits it. A rejected submission has to be appealed before the plugin is edited or resubmitted. After either action, that rejection can't be appealed.

If Hana wants the decision reconsidered, she leaves the plugin untouched, opens it from **Submissions** in the developer portal at claude.ai/directory/manage, selects **Appeal this decision**, writes her statement, and selects **Send appeal**. If she would rather make the changes, she reads **Requested changes** on the **Review** tab and resubmits, giving up the appeal.